# Review checklist: before adding a Claude plugin

Use these questions on any plugin (a package of skills, MCP connectors, and commands and agents) before adding it in claude.ai or the Claude desktop app.

**1. Where did it come from?**
For plugins listed in the directory, Anthropic puts every version through automated validation and a security scan. Plugins added from a marketplace URL (a Git repository of plugins) or uploaded as a file fall outside those checks. Add them only if you trust the source.

**2. What will Claude be told to do?**
Skills and commands are instructions, and Claude follows them. For a plugin listed on the plugins page, select it to read what it contains before selecting **Add**.

**3. Which accounts will it use?**
A plugin's connectors reach outside services using the account you connect.

**4. Does any part run code?**
Three kinds of component do: agents and hooks, a local connector, and a mod.

**5. Is one of the connectors local?**
A local connector doesn't reach a service over the internet. It runs a program on a machine, which may be your computer or one in the cloud. To spot one, look on the plugin's page for the label **Runs in each session**, or for a connector listed apart from the rest.

**6. Does it include a mod?**
A mod is code running inside Claude Code, able to change both what Claude Code does and what it shows. Decide whether you trust the mod before adding the plugin.